**Leaving Claude Opus 4.5 nothing to write but the option letter**

When the very next character of a half-written sentence has to be A, B or C, Claude Opus 4.5 (`claude-opus-4-5-20251101`, deprecated on Anthropic-operated platforms) starts there. In the Messages API, put the multiple-choice question in a `user` message and follow it with this:

```python
{"role": "assistant", "content": "The answer is ("}
```

A cap of one token is enough for the letter, and the response then ends with `stop_reason` set to `max_tokens`. An answer of several words would need a higher `max_tokens`. The technique is a prefill paired with `max_tokens=1`.